**Before copying an embeddings URL into your configuration**

When you configure HTTP calls for Voyage AI embeddings, match the host to the key you hold. First ask whether the model API key, the credential created in MongoDB Atlas, is scoped to a geography. If it is, send requests to that geography's endpoint. If it has no such scope, the host for it is `ai.mongodb.com`, as in the Atlas Embedding and Reranking API address `https://ai.mongodb.com/v1/embeddings`.